Mei is the iOS developer for a fitness studio's booking app, and she has just added video support through the Zoom Contact Center SDK. Before shipping, she wonders whether the SDK needs to hear about moments when the app comes to the foreground or is about to close.

It does. The Zoom plugin's Contact Center runbook, kept in Anthropic's knowledge-work-plugins repository on GitHub, includes an iOS-specific item under its cleanup checks: forward the app lifecycle callbacks to `ZoomCCInterface`. It names `appDidBecomeActive` and `appWillTerminate` as examples, and the list is not limited to those two.

Mei passes each such callback on to `ZoomCCInterface`. This sits alongside the runbook's other cleanup points, which say that an end action like `endVideo` does not release the service and that platform-specific cleanup such as `logout`/`logoff` and release/uninitialize APIs is still needed.